`Anthropic::InputSchema::EnumOf[...]` is the type for a tool parameter that accepts only a fixed set of values in the Claude API's Ruby SDK. It sits where `String` or `Integer` would otherwise go, inside an `Anthropic::BaseModel` input class for the tool runner (the beta helper that executes Claude's tool calls). Each field line starts with `required` for a mandatory field or `optional` for one that can be omitted, followed by a symbol name, the type and a `doc:` string.

```ruby
class GetWeatherInput < Anthropic::BaseModel
  required :location, String, doc: "The city and state, e.g. San Francisco, CA"
  optional :unit, Anthropic::InputSchema::EnumOf["celsius", "fahrenheit"],
           doc: "Temperature unit"
end
```